The feature called thinking block clearing deals with a context cost of multi-turn conversations on the Claude API. Thinking blocks are the response blocks that hold Claude's reasoning ahead of an answer. Those from earlier turns stay in the conversation, where they count as input. Clearing them frees the space that they occupy, which matters as a conversation collects reasoning turn after turn.